**Should old reasoning be stripped before a Claude fallback retry?**

For turns in which no model handover took place, the filtering happens on the API side. The Claude API discards any thinking block that the fallback model is unable to read. So those blocks are sent along as stored, and the client-side refusal fallback middleware (beta) in the Claude SDKs passes them through unchanged. Turns that do contain a `fallback` block, which marks a handover, follow different cleanup rules that depend on the SDK.